**InitParam (`tagInitParam`)**

InitParam, declared as `tagInitParam`, is a ten-field structure in the Zoom Meeting SDK, as listed in the Zoom plugin's Linux reference. It covers the web domain ("https://zoom.us"), branding name, support URL, language, crash dumps, logging, raw data options, config options and wrapper type. The log file size is given in MB and defaults to 5.

```cpp
struct tagInitParam {
    const zchar_t* strWebDomain;        // "https://zoom.us"
    const zchar_t* strBrandingName;     // Custom branding name
    const zchar_t* strSupportUrl;       // Support URL
    SDK_LANGUAGE_ID emLanguageID;       // LANGUAGE_English, etc.
    bool enableGenerateDump;            // Enable crash dump
    bool enableLogByDefault;            // Enable logging
    unsigned int uiLogFileSize;         // Log file size (MB, default: 5)
    RawDataOptions rawdataOpts;         // Raw data options
    ConfigurableOptions obConfigOpts;   // Config options
    int wrapperType;                    // SDK wrapper type
};
```